**Q: If `Join()` comes back with `SDKERR_SUCCESS`, my Zoom bot can stop retrying and treat itself as joined, yes?**

Not in the join-retry pattern shown by the Zoom plugin's Linux transcription bot guide (anthropics/knowledge-work-plugins). Its `joinMeetingWithRetry` function requires two conditions before it counts an attempt as successful: `meeting_service->Join(join_param)` must return `SDKERR_SUCCESS`, and `waitForJoinCallback()` must also return true.

```cpp
SDKError err = meeting_service->Join(join_param);

if (err == SDKERR_SUCCESS && waitForJoinCallback()) {
    std::cout << "[JOIN] Success!" << std::endl;
    return true;
}
```

When either condition fails, the attempt is treated as unsuccessful. The loop then sleeps and tries again if attempts remain, or returns false once they have run out.